The Session block in Claude Code's `/usage` screen shows API token usage and is intended for API users. On the Pro, Max and Ultra plans, the `Estimated cost` figure in that block is not the user's bill. Subscribers get their own information on the same screen: plan usage bars, activity stats, and a usage breakdown.